**Q: My app will run inside the Zoom client itself as a Contact Center App. I've been assuming that means the Zoom Apps SDK and its engagement events. Is that correct?**

Yes. The `contact-center/web` skill in the partner-built Zoom plugin (part of Anthropic's knowledge-work-plugins repository) lists a Contact Center App in the Zoom client as one of its three integration modes for Zoom Contact Center on the web. For that mode it names the Zoom Apps SDK engagement APIs and events. The `zoomCampaignSdk` pattern belongs to a different mode, the external website embed, and the iframe with `postMessage` belongs to Smart Embed. For in-client app APIs and auth flows, the skill points to the plugin's `zoom-apps-sdk` skill.